It is late in an on-call shift when a monitoring warning goes off on Nadia's phone. She has seen similar warnings before and can't tell whether this one is the usual false alarm or the start of a real incident.

The alert-investigation skill in the LaunchDarkly plugin for Claude is made for that question. It investigates an observability alert that is firing or has recently fired. The skill finds the firing, replays the value that the alert evaluated, and decides whether the alert is chronic noise or a new problem. Since it covers recently fired alerts as well as active ones, Nadia could also use it after the alert has stopped. With the plugin installed and her LaunchDarkly sign-in done, she asks Claude to look into the alert, or she invokes the skill by name:

```
/launchdarkly:alert-investigation
```